**`compliance_api_accessed` (Claude Compliance API)**

`compliance_api_accessed` is a logging event that is generated automatically for each Compliance API request and listed by `GET /v1/compliance/activities`. Its fields describe the request:

- `request_id`: the request's identifier, as returned in the response's request-id header
- `request_method`: the HTTP method, one of "DELETE", "GET", "POST", "PUT" or "unspecified"
- `status_code`: the HTTP status code, a number
- `url`: the URL that was requested
- `request_body`: the serialized JSON request body, optional and nullable